# The Life of an Organization-Owned Plugin in the Claude API, Stage by Stage

This sequence follows one hypothetical organization-owned Plugin through the Claude API's beta organization endpoints. The served version is the stored version that members receive.

**Stage 1: uploads go live.** Each call to `POST /v1/organizations/plugins/{plugin_id}/versions` uploads a new version's files and adds that version to the Plugin. As long as the served version has not been pinned, the new upload is what members are served.

**Stage 2: a rollback.** A release turns out to be faulty, so the organization calls Update Plugin, `POST /v1/organizations/plugins/{plugin_id}`, to serve an earlier stored version. Making this change pins the served version.

**Stage 3: uploads after pinning.** Further versions sent through the API are stored, yet members keep receiving the pinned one. Neither the API nor claude.ai currently offers a way to undo pinning. At this stage the newest version and the served version can differ: `GET /v1/organizations/plugins/{plugin_id}/versions` shows the stored versions with the newest at the top, and `GET /v1/organizations/plugins/{plugin_id}/versions/{version}` fetches either a version named by ID or the newest one.

**Stage 4: deletion.** `DELETE /v1/organizations/plugins/{plugin_id}` erases the Plugin and every version it holds, permanently, exactly as when an administrator deletes it in claude.ai. The same call also reaches Plugins owned by members, including members who have left the organization. Anthropic's documentation cautions that a Plugin should not be deleted merely because your pipeline did not create it, as a member or an administrator might have added it in claude.ai.